**Code review: reading a structured outputs response in Python**

A pull request adds contact extraction using the Anthropic Python SDK and structured outputs, which make Claude's reply conform to a JSON schema sent in the request. The submitted code:

```python
client = anthropic.Anthropic()

response = client.messages.create(
    model="claude-opus-5-6",
    max_tokens=1024,
    messages=[{"role": "user", "content": "Extract the contact: John Smith (john@example.com)"}],
    output_config={
        "format": {
            "type": "json_schema",
            "schema": {
                "type": "object",
                "properties": {
                    "name": {"type": "string"},
                    "email": {"type": "string"},
                },
                "required": ["name", "email"],
            },
        }
    },
)
print(response)
```

**Comment 1, approved.** The nesting is right. `output_config` contains `format`, `format` has `"type": "json_schema"`, and the schema sits under `"schema"`.

**Comment 2, change requested.** The object lacks `additionalProperties`. A raw schema needs it set to false on each object, so add `"additionalProperties": False` after the `required` list.

**Comment 3, change requested.** Printing the whole response doesn't give the caller a dictionary. The schema-conforming JSON is delivered as text in the text content block. Select that block by its type and decode it:

```python
text = next(block.text for block in response.content if block.type == "text")
contact = json.loads(text)
print(contact)
```

**Comment 4, for later.** If this schema gains constraints that the API doesn't support, run it through `transform_schema()` from the `anthropic` package before the call. The function moves those constraints into field descriptions and returns the new schema for you to edit or send. It sends nothing itself, in contrast to `client.messages.parse()`, and it takes a Pydantic model as well as a plain schema.